A helper function in Tomás's integration code stamps a fresh counter value on every outgoing message. It saved him typing, but now he needs to send one-way announcements that expect no answer, and he wonders whether the stamp belongs on them.

It does not. In the Model Context Protocol (MCP), specification 2026-07-28, such a message is a notification, and notifications MUST NOT carry an `id` field. The shape is:

```typescript
{
  jsonrpc: "2.0";
  method: string;
  params?: {
    [key: string]: unknown;
  };
}
```

`jsonrpc` is the fixed string `"2.0"`, `method` is a string, and `params` is an optional object with string keys. Tomás should keep his counter for requests, which MUST have a string or integer ID, and build notifications through a separate path that omits `id` entirely.